Six developers at a game studio use Claude Code, and each explains the studio's release routine to it differently. Their lead, Priyanka, wants everyone working from the same know-how.

Agent Skills, folders of instructions, scripts, and resources, extend Claude Code with a team's expertise and workflows. There are two ways to install them. One is via plugins from the `anthropics/skills` marketplace. The other is manual, by adding them to this directory:

```
~/.claude/skills
```

Once installed, skills are loaded by Claude automatically when relevant. Priyanka can write the release routine as a skill and share it with her team through version control. If the studio later builds a custom agent, the Claude Agent SDK provides the same Agent Skills support.